Hackathon organizers want Claude to open each team's project, fix trivial setup errors and run the tests before judging. Nobody has vetted this code, and an organizer asks who decides what the agent can touch.

The organizers' own application does. A coding agent on Claude Platform pairs the text editor tool with the bash tool:

```json
{
  "tools": [
    { "type": "text_editor_20250728", "name": "str_replace_based_edit_tool" },
    { "type": "bash_20250124", "name": "bash" }
  ]
}
```

Both are client-executed, meaning the application carries out the file operations and commands. It therefore controls which files and which commands are accessible.

Because the submissions are untrusted code, two restrictions should accompany the pairing. One is a constrained working directory, which here could be the folder of the project under review. The other is a command allowlist, so that only approved commands run.